**Printing a reasoning tally per ticket**

Support engineers at an internet provider want their outage-diagnosis agent to log, for each customer question, how many generated tokens went to reasoning. The agent is a Python SDK tool loop on the Claude API, using `claude-opus-5-6` with adaptive thinking.

Two counters, reset for each question and updated after every request, do the job. Here `send()` is the function that calls `client.messages.create` and returns the response:

```python
output = thinking = 0
while True:
    response = send()
    output += response.usage.output_tokens
    if details := response.usage.output_tokens_details:
        thinking += details.thinking_tokens
    messages.append({"role": "assistant", "content": response.content})
    if response.stop_reason != "tool_use":
        break
    # append the tool_result message here
print(f"Turn: {output} output tokens, {thinking} for thinking")
```

The `if` line confirms that `output_tokens_details` is present before `thinking_tokens` is read. Both updates sit above the `break`, so the final request of the turn is counted too.